**Q: `mcp_tool` vs `prompt` hook types in Claude Code: what's the difference?**

They hand the event to different things. An MCP tool hook (`type: "mcp_tool"`) calls a tool on an MCP server that you have configured, so it fits when the action you want already exists as a tool on one of your servers.

A prompt hook (`type: "prompt"`) sends a prompt to a Claude model for single-turn evaluation, and the model returns its decision as JSON. It fits when you want a model's judgment on the event in one exchange. If the check needs to look through files with tools like Read or Grep before deciding, the experimental `"agent"` handler type does that instead.